Priya runs a small bookkeeping practice and wants her AI agent to handle routine correspondence, but she does not want that traffic mixed into the mailbox she uses herself. She is looking for a way to let the agent have an address of its own.

AgentMail, a plugin listed in the Claude marketplace, is described as doing exactly this: it gives an agent its own email address, separate from the user's mailbox. According to its listing, the plugin lets the agent create inboxes, send and receive email, automate email workflows, and create accounts with AgentID. Priya's own mailbox stays hers, while the agent works from a different address. To get it, she opens the AgentMail page in the marketplace at claude.com/marketplace/plugins/agentmail and uses the "Add to Claude" link.